**`custom_tool_use_id` and `tool_use_id` across SDK languages**

`custom_tool_use_id` (`customToolUseId` in Java, `customToolUseID` in PHP, `CustomToolUseID` in C# and Go) and `tool_use_id` (`toolUseId`, `toolUseID` and `ToolUseID` in the same order) take the `id` of the event you are answering in Claude Managed Agents (beta). For a workflow run, an execution of an agent-written workflow, the call arrives on the primary stream with `session_thread_id` naming its thread. Answer on arrival, because the session can stay `running` while other threads work. A Python result event looks like this:

```python
{
    "type": "user.custom_tool_result",
    "custom_tool_use_id": event.id,
    "content": [{"type": "text", "text": result}],
}
```